Deployment events and Deployment run events are two groups of webhook events for scheduled deployments in Claude Managed Agents (beta). Deployment events report lifecycle changes, such as a deployment being paused, unpaused or archived. Deployment run events report the outcome of each scheduled run. What happens inside a session after a successful trigger is tracked separately, through session events delivered on the event stream or by webhooks.